**Q: Indexing source code plus files whose format I can't predict. RAG with Claude on Vertex AI. Which splitter?**

Character-based chunking suits both cases. It divides text into pieces of approximately equal character count for a RAG (Retrieval Augmented Generation) pipeline. For code or technical content it is the most reliable option, and for unknown document formats it is the safest bet. Structure-based chunking, by contrast, needs clear markers such as headers, which an unknown file might not have.

The downside of character-based chunking is that words can be cut off mid-sentence and chunks can lose context. Add overlap, so that each chunk includes some characters from its neighbors, to preserve context better.